**Q: Once I know which contract matches a question, how do I get Claude to quote the actual clauses rather than paraphrase them, ideally as a Python list?**

Look at `extract_relevant_clauses(doc_id, query)` in the Claude Cookbook's Summary Indexed Documents example. It sends the chosen document's full content and the query to `claude-sonnet-5-5` with `max_tokens=8192`. The prompt instructs Claude to extract the most relevant clauses, preserve the original legal language, separate them with `---`, and write the answer to the query.

```python
response = client.messages.create(
    model="claude-sonnet-5-5",
    max_tokens=8192,
    messages=[{"role": "user", "content": prompt}],
)
clauses = re.split(r"\n\s*---\s*\n", get_text(response).strip())
return [clause.strip() for clause in clauses if clause.strip()]
```

The regular expression splits the reply at the separator lines, and the last line discards empty pieces. `get_text` is the guide's helper for reading the reply's text.